The **Drive** option in a Claude project adds a Google Drive file to the project's knowledge, and it works only in private projects. In any other project it is dimmed and shows **Only accessible from private projects**. To use it, open the private project and, in the **Files** or **Context** section, select **Add** or the **+** button, whichever appears. Select **Drive**, then search for the file, paste its Google Drive URL, or select it from the list.